A bike-share operator already validates its data with Zod and wants Claude to answer riders by calling a function that counts bikes at a station.

The Anthropic TypeScript SDK's beta helper `betaZodTool` defines such a tool from four parts: a `name`, an `inputSchema` written in Zod, a `description`, and a `run` function that receives the input. The beta method `toolRunner` then executes it:

```typescript
import { betaZodTool } from "@anthropic-ai/sdk/helpers/beta/zod";
import { z } from "zod";

const anthropic = new Anthropic();

const bikeTool = betaZodTool({
  name: "count_bikes",
  inputSchema: z.object({ station: z.string() }),
  description: "Count the bikes available at a station",
  run: (input) => `${input.station} has 4 bikes available`
});

const finalMessage = await anthropic.beta.messages.toolRunner({
  model: "claude-opus-5-6",
  max_tokens: 1000,
  messages: [{ role: "user", content: "Any bikes at Harbor Station?" }],
  tools: [bikeTool]
});

console.log(finalMessage.content);
```

The runner passes the model's input to `run` and returns the result to the model. The rider's answer is in `finalMessage.content`.